A debate-practice app keeps live sessions on the server with message threads, the Claude Messages API beta (`thread` field, `message-threads-2026-08-12` header on every request). Its developer adds two jobs: weekly bulk scoring of finished debates, and a check of how many tokens a live debate holds. Reusing the live request body fails for both, because threads support neither Message Batches nor token counting. The scoring job can use Message Batches only with requests that omit `thread` and carry each debate in full. For the size check, the app runs token counting on the whole conversation from its own stored copy, together with `system` and `tools`, and without `thread`. Counting just the latest continue request would understate the total, since a continue request holds only the messages since the previous response and leaves `system` and `tools` out.